Two protocol designers have sketched a cleaner way to do something MCP already supports. They would like to tell everyone to stop using the old way now and publish the new way a release later.

SEP-2596, the Model Context Protocol's feature lifecycle policy (created 2026-04-17, Final), does not allow that order. When a deprecation SEP's migration path names a replacement, the replacement MUST be Active in the revision where the deprecation takes effect. Active means the feature belongs to the Current specification revision and has no planned removal. While the replacement exists only in `draft`, the old feature does not count as deprecated under the policy.

The designers do not need an extra release, though: the replacement and the deprecation MAY land together in one revision. SEP-2596 records the design as accepted, and later changes to the protocol appear in the current specification.